Two times matter when writes fail under Anthropic's Enterprise Frontier Safeguards, a beta feature, and both count from the request. About 46 hours is the window for restoring the bucket, with every workspace left on it, to avoid possible data loss. By about 72 hours Anthropic ends its retries, and deletion follows with no recovery possible for anyone. These figures apply to Sealed Safety Data, meaning encrypted prompts, responses, and model reasoning, bound for a customer-owned Google Cloud Storage bucket.